**If I archive a service account in Claude's Admin API, I assume the federation rules pointing at it get cleaned up along with it?**

They don't, and the call fails instead. While a live Workload Identity Federation rule references a service account or an issuer, archiving that account or issuer returns `400`. Archive the rule first, as in this Python SDK sequence:

```python
client = anthropic.Anthropic()

client.organization.federation.rules.archive("fdrl_01ABCDEFabcdef0123456789XY")
client.organization.service_accounts.archive("svac_01ABCDEFabcdef0123456789XY")
```

If several live rules reference the account, each one needs archiving. Archiving rules, issuers and service accounts is a soft delete and is idempotent: a second archive call on something already archived succeeds, so you can rerun the sequence after an interruption.